**A call that throws versus a reply with no text**

Code that calls Anthropic's Python support chatbot can meet two failure cases, and only one interrupts execution. An exception during the Claude API request is captured as `{"error": str(e)}` and comes back as a string beginning "An error occurred: ". A response lacking a text block to show is raised as an exception. The handling of the follow-up call after a tool run shows both:

```python
if "error" in follow_up_response:
    return f"An error occurred: {follow_up_response['error']}"
```

```python
if response_text is None:
    raise Exception("An error occurred: Unexpected response type")
```

`generate_message` does the capturing, and `process_user_input` does the returning and raising.